**Controlling which hosts receive a vault secret**

To have a secret substituted only into an agent's requests to specific hosts, list those hosts in `allowed_hosts` and use the type `"limited"`. The alternative, `"unrestricted"`, substitutes the secret wherever the network policy of the session's Environment allows outbound traffic, which leaves that policy as the sole limit on the secret's reach. This choice applies to `environment_variable` vault credentials created with the beta Claude API endpoint `POST /v1/vaults/{vault_id}/credentials`, where it is the `type` of the required `networking` object.